Python's `messages.stream()` and its equivalents in other Anthropic SDK languages are the only way of reading a stream that puts the model response on the stream's OpenTelemetry span. This applies in content mode, the `traces.content_mode` setting of `content` that includes prompts and responses in spans (the default is `metadata_only`). The equivalents are:

- Go: `Messages.NewStreaming()`
- Java: `messages().createStreaming()`
- C#: `Messages.CreateStreaming()`
- PHP: `messages->createStream()`
- Rust: `create_stream(params).accumulate()`

A stream read any other way produces an `anthropic.messages.create` span without the response.